To find out what state your own storage bucket is in under the Enterprise Frontier Safeguards beta, open the Claude Console and go to https://platform.claude.com/data-controls/retention, which is the Data retention page. Make sure the selection at the top is **Organization**. Each customer-owned storage bucket, whether Amazon S3 or Google Cloud Storage, has its status displayed under the heading **Storage destinations**.